Tool calls written as text are an occasional artifact of Claude Opus 5 with thinking disabled. The model puts the call into its user-facing text and emits no `tool_use` block, the structured form a tool call is supposed to take. The turn completes normally, yet the call never runs. In agentic loops the leaked text remains in the conversation history, so later turns are affected too. Tool-heavy workloads such as search see it most often.